**Q: pyright is complaining about my change to anthropic-sdk-python. How much loosening or silencing is allowed?**

Very little. The typing rules in the repository's CLAUDE.md contributor guide ask for precise types: avoid `Any`, `object`, and `cast(Any, ...)` unless absolutely necessary, and describe an accepted shape with a Protocol. Every TypeVar gets a `bound=` unless it is meant to be fully generic, like `_T`.

A suppression, meaning a comment that silences a checker error, must name its rule and have an obvious reason. It takes this form, with `reportX` standing for the rule's name:

```python
# pyright: ignore[reportX]
```

File-wide pyright pragmas should not be added.